A meeting-notes product moved its Claude API calls into a new shared client. The request body came across intact, but now each call returns a 400 `invalid_request_error` whose message ends in:

```text
block_binding: Extra inputs are not permitted
```

The body still includes `thinking.block_binding`, a beta field. Its `prefix_mismatch_behavior` option can be set to `"drop_block"` to continue a conversation after a thinking block is rejected as bound to a different conversation. The new client no longer sends the beta header that goes with it, and sending the field without the `thinking-binding-controls-2026-08-01` header produces this error.

There are three fixes: add the header, turn thinking on, or remove the field. Since this team still wants the recovery behavior, it restores the header. On Claude Sonnet 5.5 and Claude Haiku 5.5, `block_binding` works only with `thinking: {"type": "adaptive"}`.